A developer at a publishing house copied a working Python loop into TypeScript line by line. His version reads `message.content` to show what Claude said, and it never finds the text he expects there.

The path differs between the two languages. In the TypeScript Claude Agent SDK, `AssistantMessage` and `UserMessage` wrap the raw API message inside a `.message` field. The content blocks (pieces such as text or a tool call) are therefore one level deeper, at `message.message.content`. The shorter `message.content` is how the Python SDK exposes an `AssistantMessage`'s blocks.

```typescript
import { query } from "@anthropic-ai/claude-agent-sdk";

for await (const message of query({ prompt: "Summarize this project" })) {
  if (message.type === "assistant") {
    for (const block of message.message.content) {
      if (block.type === "text") {
        console.log(`Claude: ${block.text}`);
      }
    }
  }
}
```

He needs the same doubled path when he reads tool results from a `UserMessage`.